**Briefing for operators: the OpenShell policy advisor files in claude-quickstarts**

*Origin.* The directory `managed-agents/self-hosted-sandboxes/openshell-policy/sandbox/openshell-skills/` in the anthropics/claude-quickstarts repository holds NVIDIA OpenShell's policy advisor guide, which consists of two files. One is the `SKILL.md` of the `openshell-policy-advisor` skill. Both were taken from OpenShell v0.1.2 with no modifications and are licensed under the Apache License 2.0, with a `LICENSE` file in the same directory.

*Why the repository carries a copy.* According to the directory's README, OpenShell's supervisor installs these files at `/etc/openshell/skills/` itself. Under the 0.1.2 docker driver, however, the workload runs non-root with no capabilities and cannot be written to, so the files never arrive. The sandbox image copies them to that location instead. The README tells operators to replace them with the same files from whichever OpenShell release they run.

*What an agent following the skill will send.* After a request fails with `policy_denied` and the user's task still needs it, the agent is told to ask for a policy change by means of a proposal. The skill specifies the narrowest one, submitted to `http://policy.local/v1/proposals`. The agent then waits on `/v1/proposals/{chunk_id}/wait?timeout=300`.

*What holds the agent back.* The skill allows a second attempt at the denied request in one case only, which is after the proposal is approved with `policy_reloaded: true`. Until that approval arrives, an agent that follows the instructions does not repeat the request.